**Q: Is there a full worked example in the Zoom plugin for Claude that combines REST calls with webhooks? What is it built on?**

There is one. The Zoom plugin (partner-built/zoom-plugin in the anthropics/knowledge-work-plugins repository) has a use case called "Meeting Details with Event Subscription", and its "Complete Integration Example" is a Meeting Dashboard Integration written for Node.js. It relies on three modules:

```javascript
const express = require('express');
const axios = require('axios');
const crypto = require('crypto');
```

Express serves the routes, axios calls Zoom, and crypto computes the webhook hashes. The example chains two of the plugin's skills: zoom-rest-api gets the meeting details, and webhooks delivers real-time event updates as the meeting starts, ends, and participants join or leave.